**Q: The Token Weather screenshots were made with Claude Haiku 4.5. Does that mean the mod runs on Haiku behind the scenes?**

It doesn't; the Token Weather mod calls no model at all. The mod was built with Claude in Claude Code, and Claude Haiku 4.5 was the session model for the test runs and screenshots. The README's stated reason for that choice is the model's 200k context window, which shows the forecast change within a few turns. In use, Token Weather reads the context window of whichever model the session has, and on a 1M-token window ordinary work stays at ☀ Clear for a long time.